**`claude-sonnet-5-5` and Claude Opus 4.1 in the TypeScript Vertex SDK**

The model name `claude-sonnet-5-5` was added to the Anthropic TypeScript Vertex SDK, Anthropic's TypeScript package for Google Vertex, in version 0.20.0 on 2026-09-28. Claude Opus 4.1 was the subject of an earlier change: version 0.17.0, released on 2026-06-05, marked that model as deprecated.